**Comparison: overview page, Console and generated interface in launch-your-agent**

A founder who builds a Claude Managed Agents agent with the `launch-your-agent` Claude Code skill meets three different ways of looking at that agent. The CLAUDE.md file of the anthropics/launch-your-agent repository gives each a distinct role.

| Surface | Role | When it appears |
|---|---|---|
| Overview page | Describes the agent, styled as a live schema | Generated by the skill as part of the build |
| Console | Live observability of the agent | Linked from the overview page at the end |
| Generated interface | Graphical output, a results viewer, or a way to interact with the agent | Offered as a tailored extension |

The overview page resembles a live schema but only describes. Its design is a warm-light schematic, chosen over doc cards, with nodes leading from trigger to worker-in-environment to output and grading, plus a lane for the run log and a rail for versions. To remain quick to skim, it carries neither never-dos nor audience prose.

Because the page is describe-only, the Console still covers watching the agent live.

A generated interface is a separate thing built on top of the agent. It takes whichever form suits the founder's need: graphical output, a results viewer over the Files/Sessions API, or some means of interacting with the agent. The skill treats it as a standard offer among tailored extensions, the upgrades suggested for the founder's particular use case. It is never a default in v0, the first scoped version that the skill launches and grades.